**Q: Handing a spec to our networking team: what must the TLS load balancer in front of a self-hosted Claude Managed Agents server on Kubernetes do?**

The load balancer or ingress that terminates TLS ahead of the `cma-server` Service has these requirements:

- Request paths and headers pass through unchanged.
- Request bodies up to 32 MiB are accepted. If you use the Files API, uploads need higher limits.
- Responses pass through unbuffered and are never cached.
- A `POST` that a server already accepted is never resent.
- The default read timeout is 2 minutes.
- Git requests, on paths matching `^/cma-[a-z]+/git/`, get a read timeout of 10 minutes.
- Traffic goes only to servers that are ready.

The `cma-server` Service already handles that last item. A load balancer that reaches the pods directly has to probe `/cma-server/readyz` on each pod and skip any returning `503`.